**What must my rewrite script leave alone?**

*I'm scripting the split-metadata edit for our Claude Enterprise MCP tunnel. It rewrites hostnames in the authorization server's document to the tunnel hostname. Which keys go on the skip list?*

Skip `jwks_uri` and any introspection endpoint. The MCP server is the caller for those, so they remain on a hostname that the MCP server can reach. A tunnel hostname accepts connections only from Claude.

Also make sure that the output keeps `S256` in `code_challenge_methods_supported`:

```json
{
  "code_challenge_methods_supported": ["S256"]
}
```

Exclude `authorization_endpoint` from the rewrite too, because it needs a hostname that browsers can reach. The tunnel hostname belongs on what Claude calls: `issuer`, the token and registration endpoints, and any revocation or userinfo endpoint.